Two jobs at a music-streaming startup need the Claude API: a playlist namer and a lyrics tagger. The developer fills in one access rule with the first job's subject and the second job's team label, expecting either to be enough. Neither job gets in.

In Workload Identity Federation (WIF), a federation rule's `match` block decides whether an incoming JWT is accepted. Its matchers are `subject_prefix`, `audience`, `claims` and `condition`, and the JWT must satisfy every populated one:

```json
"match": {
  "subject_prefix": "job:playlist-namer",
  "claims": { "team": "lyrics" }
}
```

This block accepts only a token with both properties. A separate rule for each job solves it.

Stripping the block down too far also fails. At least one of `subject_prefix`, `claims` or `condition` must be set. Anthropic rejects an empty or `audience`-only block, which guards against rules that accept every token from an issuer.